The briefing guide for Common Room's weekly-prep-brief skill lists the strategic account first in its table of research depths. It describes such an account as large, with high ARR (annual recurring revenue), and assigns it Full depth. For a strategic account, Full depth means that Claude is to research the account itself and all attendees of the meeting. The skill is part of the partner-built Common Room plugin in Anthropic's knowledge-work-plugins repository.